`rbac_group_id` is the single path parameter of Update RBAC Group, a beta endpoint of the Claude API for Claude Enterprise organizations. It is a string holding the ID of the RBAC Group whose name should change, and it fills the last segment of the URL. A group ID looks like `rbac_group_012rppKaSVsmTo6NqRDXQXNF`. The ID of a group with source type `"scim"` points to a group that the API cannot modify.

```
POST /v1/organizations/rbac_groups/{rbac_group_id}
```